**Q: How do I tell whether results on my Claude API eval will carry over to the live product?**

Pull a handful of eval cases and read them next to real production traffic. You are checking whether the cases look like what the application actually receives. Suppose the eval holds tidy one-line questions while users send rambling messages with pasted errors; that is a divergence, and scores may transfer only partly.

The goal is a case set whose distribution matches production. Where an obvious gap remains, name it up front when you present results, so that anyone reading the numbers can calibrate how far they apply to real use.